Builders who want Hyperliquid trading data for their own use have two routes named in one Claude marketplace listing: a REST API and live WebSocket streams. Revenue and user analytics for builder DEXs are available to them as well. The listing belongs to Coinversa Pulse, and it describes what these routes carry as the same data that the plugin provides in Claude.